Two habits need review before Messages API code moves to Claude Haiku 5.5: replaying saved conversations under a different account, and editing `system`, `tools`, or earlier `messages` in the middle of a conversation. The first is fixed by sending each conversation through its original account. The second matters when reasoning content is returned to the API, and the fix is to only append. Both rules concern thinking blocks, which hold the model's reasoning.